**Q: We swapped the private key on our GitHub App for GitHub Enterprise, and I think somebody changed the CA cert too. How do I confirm from Claude's activity records what was actually replaced?**

Find the `ghe_configuration_updated` activity in the Compliance API feed (`GET /v1/compliance/activities`), which records an admin updating a GitHub Enterprise (GHE) configuration. It has five boolean flags, each saying whether a value was replaced in that update:

- `github_app_private_key_updated` covers the GitHub App private key.
- `custom_ca_certificate_updated` covers the custom CA certificate.
- `github_app_client_secret_updated` covers the GitHub App client secret.
- `webhook_secret_updated` covers the webhook secret.
- `read_replica_hostnames_updated` covers the read replica hostnames.

The first two answer your case. Each flag is optional and can be null. Secret credentials themselves never appear in the record.